# How to Keep a Zoom WebSocket Alive in Node.js

The partner-built Zoom plugin for Claude, in the anthropics/knowledge-work-plugins repository, includes a reference skill named `setup-zoom-websockets`. A Zoom WebSocket is a persistent connection that an app opens to Zoom in order to receive events such as `meeting.started`. The skill gives two steps for keeping that stream running.

**Step 1: Send a heartbeat.** A heartbeat is a periodic signal that shows the connection is still in use. According to the skill, these connections require heartbeats because Zoom will close a connection that sits idle. Its keep-alive pattern pings every 30 seconds, and it first checks `readyState` so that the ping goes out only while the socket is open:

```javascript
// Send ping every 30 seconds
setInterval(() => {
  if (ws.readyState === WebSocket.OPEN) {
    ws.ping();
  }
}, 30000);
```

In this snippet, `ws` is the socket object and `WebSocket` comes from `require('ws')`.

**Step 2: Reconnect when the connection closes.** For reliability, the skill recommends automatic reconnection. Its sample wraps `connectWebSocket()`, the quick-start function that fetches an access token and opens the socket:

```javascript
function connectWithReconnect() {
  const ws = connectWebSocket();
  
  ws.on('close', () => {
    console.log('Connection lost. Reconnecting in 5 seconds...');
    setTimeout(connectWithReconnect, 5000);
  });
  
  return ws;
}
```

When the `close` event fires, the handler logs a message and schedules `connectWithReconnect` to run again after 5000 milliseconds. The two timers serve different purposes: the 30-second interval runs while the socket is open, and the 5-second delay starts only after the socket has closed.